# Decision Guide: Responding to a Margin in a 3-Statement Model

A margin expresses a profit line as a percentage of revenue. The 3-statement-model skill, in the model-builder agent plugin of the GitHub repository anthropics/financial-services, sets reasonability flags that label unusual margins as ERROR, WARNING or FLAG. The questions below work through them.

**Is Gross Margin below 0%?** This is an ERROR, and the action is to review COGS (cost of goods sold).

**Is Gross Margin above 80%?** The skill raises a WARNING and asks for revenue and COGS to be verified.

**Is EBITDA Margin below 0%?** A FLAG marks operating losses. EBITDA is earnings before interest, taxes, depreciation and amortization.

**Is EBITDA Margin above 50%?** That level is unusually high and draws a WARNING.

**Is Net Margin below 0%?** The result is a FLAG for net losses, which may be acceptable when the company is in a growth phase.

**Is Net Margin greater than Gross Margin?** The skill treats this as an ERROR that points to a formula issue.

After the level of each margin is assessed, its direction decides any highlighting. A positive trend receives no special formatting, although subtle green is allowed. A negative trend is flagged for review with subtle yellow. When a margin sits below the peer average, the modeler should consider highlighting it for discussion.

Whatever the outcome, margin % rows share one base format: indented, in italics and shown to 1 decimal place.